A developer of a daily sales-report generator saves each morning's response `id` and plans to compare it with the next morning's request to learn why caching fails. That gap works against cache diagnostics on Claude's Messages API. For each request that includes the `diagnostics` object, the API stores a fingerprint, a lightweight record made of hashes and token-count estimates, and looks it up when a later request supplies `previous_message_id`. Fingerprints expire after a short period, and a lookup made after too much time returns `previous_message_not_found`, which is not evidence that the request changed.

Comparisons should run between closely spaced requests. The developer can build the report request twice in quick succession, sending `"previous_message_id": null` in the first and the first response's `id` in the second, then read `cache_miss_reason` from the second response.